CodeRabbit's orchestration layer is a system the company built on Claude to address misalignment between what a developer meant and what a coding agent built. It moves the hard decisions upstream, to a point before any coding agent starts executing. To do so, it takes vague requirements and turns them into structured plans that can be reviewed. The layer is the subject of the webinar "Plan First, Ship Faster: How CodeRabbit Built Agent Orchestration on Claude."